**Where cost and speed savings come from in a Claude application**

An application that performs well on Claude Opus 5.6 may still cost more, or respond more slowly, than its owners want. Cost and speed are two of the three criteria for choosing a model on Claude Platform, the third being the capabilities that the application requires. Cost covers the budget for development and production alike, and speed describes how quickly responses must come back.

A team that started capability-first has implemented with Claude Opus 5.6, optimized its prompts for that model, and evaluated the results. As the workflow matures, two moves improve efficiency: lowering the effort level, or trying a more efficient Claude model.

Effort deserves early attention. Several Claude models support this parameter, which exchanges intelligence for speed and cost, and tuning it often works better than a model switch. The model's recommended effort level is the baseline, and evals show whether a different level serves the application.

Fast mode addresses speed with a different trade. On supported models it delivers up to 2.5x higher output speed, and that speed comes at premium pricing. A team whose concern is the budget has to account for the premium.

Some projects are better served by an efficiency-first start on Claude Haiku 5.5. That route fits prototypes and early development, applications with tight latency requirements, cost-sensitive implementations, and straightforward tasks at high volume. The team tests the use case thoroughly and checks whether performance meets requirements. Iteration is quick, development costs are lower, and for many common applications the result is often sufficient.